The owner of a small travel agency likes the idea of an assistant that seems to be present all day. He wonders whether that means software thinking nonstop and spending tokens, the units of model usage, through the night.

It does not, according to William Hu's guide "Building always-on agents" for the Claude Platform, dated November 13, 2026. Hu writes that "always on" is just a description of the user experience. The agent works in runs: it receives an event, completes its task, saves information about what happened and goes back to sleep. Long stretches asleep separate the runs, and no tokens are spent during them.

The sense of constant presence comes from repetition. In Hu's words, "Each run is brief, but the cycle keeps going indefinitely, and that’s what makes the agent feel like it’s always on."